**`docker compose up --build -d` and network access on first start**

`docker compose up --build -d` needs network access the first time it runs for self-hosted Claude Managed Agents. During that first build, the Compose stack pulls from three places: Docker Hub, the Alpine package repositories, and GitHub releases. Having the release archive on disk is therefore not sufficient, and the Docker host has to be able to reach all three sources.